A medical coder following an automated chart extraction wants to know what happens once the values have been pulled from a note, and whether the diagnosis codes get any further check. In the clinical-note-extract skill from Anthropic's anthropics/healthcare GitHub repository, the extraction step, Step 2, ends with two instructions. Claude returns the record in the output shape defined in rules.md, and then proceeds to Step 3, code validation, for every field with `type: code`. The skill's README describes a validation pass after extraction that includes a span check and a per-system code lookup. For the coder, the schema setting is what matters: her diagnosis fields go on to code validation when they are declared with `type: code`.